**Q: My understanding is that the litigation-legal plugin shows me what it's about to write before a matter update touches any file. True?**

True. Before writing anything, the `/matter-update` skill in Anthropic's litigation-legal plugin tells Claude to show the user two things: the entry for the matter's `history.md` file and the YAML diff for `_log.yaml`, the matter log. The confirmation wording is:

> Here's what I'll append and update. Good to commit?

Silently changing the log is also on the skill's list of things it does not do. Every field change is shown to the user before the write.